# Eight Ratios in the comps-analysis Skill, Grouped by Denominator

A comparable company analysis, or "comps," sets a group of peer companies side by side on operating metrics and valuation multiples. The comps-analysis skill, part of the market-researcher plugin in Anthropic's financial-services GitHub repository, gives Claude a reference list of eight common ratios for this work:

```excel
Gross Margin = Gross Profit / Revenue
EBITDA Margin = EBITDA / Revenue
FCF Margin = Free Cash Flow / Revenue
FCF Conversion = FCF / Operating Cash Flow
ROE = Net Income / Shareholders' Equity
ROA = Net Income / Total Assets
Asset Turnover = Revenue / Total Assets
Debt/Equity = Total Debt / Shareholders' Equity
```

The list is easiest to learn by looking at what sits below the line.

**Revenue.** All three margins divide by revenue. They differ only in the numerator, which is gross profit, EBITDA (earnings before interest, taxes, depreciation and amortization) or free cash flow (FCF).

**Operating cash flow.** FCF Conversion is the one ratio with this denominator. It shares its numerator with FCF Margin, so the two are easy to confuse: the margin measures free cash flow against revenue, and conversion measures it against operating cash flow.

**Total assets.** ROA (return on assets) puts net income over total assets. Asset Turnover uses the same base with revenue on top, which makes it the only formula in the list where revenue is the numerator.

**Shareholders' equity.** ROE (return on equity) divides net income by shareholders' equity, and Debt/Equity divides total debt by that same figure.

The two return ratios therefore have net income in common and are told apart by their base, equity for ROE and assets for ROA.